To find where the closed Claude Science desktop app stored your projects, look first in your home folder, the default place. If you picked a different data location in the app's Settings (Settings > Storage > Data location), a config file records it even without the app: read the `data_dir =` line in `.claude-science/config.toml`. Projects made earlier may remain in an **orgs** folder at the default spot, so move each location into Claude separately. That default spot is the `.claude-science` folder, which shouldn't be deleted.